**My cron job runs Claude Code fine with `HTTPS_PROXY=proxy.example.com:8080`. So the `http://` prefix is optional now, right?**

No, don't rely on that. Starting with Claude Code v2.1.327, some starts proceed even though the `HTTPS_PROXY` value lacks `http://`, but this happens only where neither standard input nor standard output is a terminal. A launch by cron fits that description, and so does a launch by Claude Desktop or by an SDK. Your job working tells you nothing about sessions started another way.

Write the proxy as a complete URL, even if a bare `host:port` works in some of your sessions:

```bash
export HTTPS_PROXY=http://proxy.example.com:8080
```